# The two components of Khalid Saidi's Sales Navigator Guide plugin, compared

Khalid Saidi's Sales Navigator Guide, a Claude marketplace plugin that acts as an independent guide to LinkedIn Sales Navigator, is made of two parts. Its listing describes one part by where it connects and the other by what it asks Claude to do.

| Component | How the listing describes it |
|---|---|
| Guide for Sales Navigator | Connects to skills.khalidsaidi.com |
| linkedin-sales-navigator | Instructs Claude to explain Sales Navigator from the author's notes and to help with three user tasks |

**Guide for Sales Navigator** has the shorter entry. The listing gives a single detail about it, the address skills.khalidsaidi.com.

**linkedin-sales-navigator** has a description written as an instruction to Claude. It begins: "Explain LinkedIn Sales Navigator from the author's paraphrased notes on its public help articles, dated 2026-11-05". That wording fixes the basis for the explanations, namely the author's own paraphrase of help articles that are public, with the date 2026-11-05 attached. The instruction goes on to name three kinds of help for the user:

1. planning prospecting
2. interpreting results that the user shares
3. drafting outreach

The second task carries a condition, since the results in question are ones the user has shared.

Although one component has LinkedIn's name in its identifier, the plugin is not affiliated with LinkedIn. Both components appear on the same marketplace page, claude.com/marketplace/plugins/guide-for-sales-navigator, under the author's name, Khalid Saidi.